A travel planning product defines its assistants with Claude Managed Agents on Claude Platform on AWS. A deploy job creates, edits and retires them, and a viewer page shows each assistant with its revision history. The developer cannot find a permission for the history.

`GetAgent` already covers it. The agent routes map to these `aws-external-anthropic` IAM actions:

| Route | IAM action |
| --- | --- |
| `POST /v1/agents` | `CreateAgent` |
| `GET /v1/agents` | `ListAgents` |
| `GET /v1/agents/{id}` | `GetAgent` |
| `GET /v1/agents/{id}/versions` | `GetAgent` |
| `POST /v1/agents/{id}` | `UpdateAgent` |
| `POST /v1/agents/{id}/archive` | `ArchiveAgent` |

The viewer gets `ListAgents` and `GetAgent`. The deploy job gets `CreateAgent`, `UpdateAgent` and `ArchiveAgent`. CloudTrail classifies all five actions as Data events, meaning high-volume, data-plane operations.